**Sharing a brand with everyone or keeping it on one machine**

Giving every user the same brand in Claude Desktop on third-party (3P) is an admin's job: the admin sets it up as a plugin, and an update means publishing a new version and changing the commit in the settings. This organization design system is available to all users the settings reach. Someone who needs a brand only for their own work adds it in Settings, where nobody else can use it, and refreshes it by choosing the folder again or asking Claude. That is a design system on one computer. The two kinds can coexist, and the user picks between them. Both need version 5.11492.0 or later.